**Naming the workspace when listing review cases on AWS**

Of the three example calls to the beta List Review Cases endpoint, only one names a workspace. The direct Claude API call and the Google Cloud (Anthropic managed) call send just a version header and an `Authorization` header. The Claude Platform on AWS call adds the workspace ID next to its AWS signing options, in a header named `anthropic-workspace-id`.

```bash
curl https://aws-external-anthropic.$AWS_REGION.api.aws/v1/compliance/review/cases \
    -H 'anthropic-version: 2026-10-21' \
    --aws-sigv4 "aws:amz:$AWS_REGION:aws-external-anthropic" \
    --user "$AWS_ACCESS_KEY_ID:$AWS_SECRET_ACCESS_KEY" \
    -H "x-amz-security-token: $AWS_SESSION_TOKEN" \
    -H "anthropic-workspace-id: $ANTHROPIC_AWS_WORKSPACE_ID"
```